A chief technology officer is sketching how her engineers might work two years from now. She asks whether people will still start most AI coding jobs themselves, or whether the software will come to them.

Silas Alberti, SVP of Research at Cognition, the company that builds the AI software engineer Devin, gave a forecast in a claude.com article dated July 10, 2026. In a year or two, he said, 90% of agent sessions will be proactive ones. A proactive session, in his description, finds a problem, scans the codebase and messages the engineer with the fix. He expected this to become the default for engineering teams.

The 90% figure is Alberti's prediction, so her plan should label it that way. Devin could already do some of this, such as monitoring production and triaging a spike on its own.